**Surely the API tells me when a session can't start properly? Our self-hosted worker claimed a Managed Agents session with a memory store attached, and the events look clean, but nothing is happening.**

Clean events don't rule out a failure here. In Claude Managed Agents (beta), when a self-hosted worker can't mount a memory store, it fails the work item and the session emits no error event. What you see from the session's side, shortly after the claim, is an `idle` session whose stop reason is `requires_action`.

The reason is recorded in the worker's log, so read that next. Look for a line about a missing sessions token, something already existing at the store's path, or a folder that could not be created.